Amazon Bedrock (bedrock-runtime) and Claude Platform on AWS have nearly the same model list for the browser use tool, which lets Claude operate webpages in an application-run browser through the Messages API. Their Fable, Opus, Sonnet, and Haiku entries match exactly. The only difference is Claude Mythos 5.2 and Claude Mythos 5.1: bedrock-runtime lists both, and Claude Platform on AWS lists neither.